**Q: Our Flutter app on the Zoom Video SDK has chat and recording but no sharing or transcription. After an upgrade, I figure we only need to smoke test the two we have. Correct?**

Correct. The last step of the Flutter Video SDK upgrade checklist in the partner-built Zoom plugin, found in anthropics/knowledge-work-plugins on the Version Drift page, reads: "Re-run smoke tests for chat/share/recording/transcription if used." A smoke test is a quick check that a feature basically works. The step names four features (chat, share, recording and transcription) and applies to those the app uses. For your app, that means chat and recording. This is the fifth and final step, coming after the checks on package content, enum names and signatures, the lifecycle, and event constants and error mappings.